A manufacturing engineer reviewing a price wants to know where the milling time came from: a current process plan, last year's real results, or a guess. The quote-build skill in the Claude for Manufacturing plugin tells Claude to flag capability before any pricing, and then to take machine hours per operation from a labelled ladder with four rungs:

1. the current routing
2. actuals from closed jobs
3. the confirmed design
4. first principles

Three rules govern the ladder. Setup time and run time stay separate at every rung. A superseded routing is shown but never priced. A value labelled `probable_standard` never outranks rung 3, the confirmed design. Because the ladder is labelled, each hour figure can be traced to its basis. The engineer looks for this in the internal material, since hours and basis labels are kept out of the customer's quote.